`web_search` is the tool name used by all versions of the web search tool in Claude Platform's beta Messages API (POST `/v1/messages`). It is the identifier by which the model calls the tool. Versions are told apart by the `type` field of the tool definition, and there are three of them: `web_search_20250305`, `web_search_20260209` and `web_search_20260318`.

```json
{"type": "web_search_20250305", "name": "web_search"}
```